Two screens in a meal-planning app need different things from the same Python backend. The cook-along view shows what Claude does along the way, such as checking the pantry and scaling a recipe. The weekly email wants only the finished plan.

The Claude SDK tool runner (beta), which runs tools and passes their results back to Claude automatically, serves both. The backend creates a runner with `client.beta.messages.tool_runner(...)` and then chooses how to consume it. Looping yields every intermediate message:

```python
for message in runner:
    print(message)
```

When those messages aren't needed, the runner can be driven to the end and asked for the last one:

```python
final_message = runner.until_done()
```

The first form suits the cook-along view and also allows an early `break`. The second suits the email job. Other SDKs spell the final-message call differently; PHP, for example, uses `runUntilDone()`.